**Desktop scheduled tasks: MCP servers, permissions and intervals**

Claude Code Desktop scheduled tasks, which run on the user's machine, take their MCP servers from config files and from connectors. Permission prompts can be configured separately for each task. The minimum interval depends on how the schedule is set: when Claude sets it, a task can repeat as often as every 1 minute, but the app's forms allow no interval shorter than 1 hour.